**When Claude for M365 logs the details of a crash**

Two conditions must both hold before a Claude account user's crash details are logged: the organization's settings have loaded, and they allow third-party analytics. Third-party platform deployments of Claude for M365 follow another rule, where only management from the Enterprise Admin Console stops the sending. What goes out is the type of error, its location in the code, an HTTP status if there is one, the add-in version, and a session ID, without the error's text. This entry is the crash log record, and it follows the add-in's other logs to Anthropic or to a custom collector.